A developer who wants to see Claude build, examine and change spreadsheets from inside a desktop program can run a sample that Anthropic published for that purpose. The sample is an Electron app that uses the Claude Agent SDK, and it comes with a firm limit: it belongs in local development, and neither production deployment nor large-scale use is what it is meant for. This sample is the Excel Demo, found under `excel-demo` in Anthropic's repository of Claude Agent SDK demos.